Two limits separate a narrow residuals clause from a broad one in a non-disclosure agreement. The clause should reach only information that individuals retain in unaided memory, and trade secrets and patented information should fall outside it. The alternative that also passes the screen is an NDA with no residuals clause. This is the standard that Claude is told to apply by triage-nda, the NDA pre-screening skill in the legal plugin of Anthropic's knowledge-work-plugins repository on GitHub.